Saving context and memory is why one clinical trial workflow in Anthropic's Life Sciences Marketplace for Claude Code forbids Claude from reading all of its step files up front. A step's instruction file, called a subskill, is to be opened only at the moment that step runs and is actually needed. Picking up interrupted work is automatic, since the workflow resumes from whatever waypoint files (its stored analysis data) already exist. Both behaviors are written into the execution rules of the clinical-trial-protocol-skill.